**How to plan a connector usage report with the Claude API**

Suppose an analyst wants to see how much each connector was used on one particular day. The Claude API has an endpoint for that question, named Get Connector Usage, and a report can be planned around it in four steps.

1. **Pick the day.** Get Connector Usage returns usage for a given day, so the report starts with a decision about which day it covers. An analyst who wants to compare a Monday with a Tuesday is asking about two separate days.

2. **Use the right method and path.** The call is a GET request to `/v1/organizations/analytics/connectors`.

3. **Follow the cursor.** The endpoint paginates with cursors. In cursor-based pagination, results are divided into pages, and a position marker called a cursor lets the client pick up after the last page it received. Code that builds the report should be written to handle more than one page.

4. **Organize the output by connector.** Because the endpoint gives per-connector usage, a natural layout for the report is one row for each connector on the chosen day.

Anthropic's reference entry for Get Connector Usage is on the page titled Connectors on platform.claude.com.